Suppose a Claude model has stopped receiving updates, with deprecation only a future possibility: Anthropic calls that state Legacy. When the model still serves requests but has lost Anthropic's recommendation and gained a named replacement plus a retirement date, the label is Deprecated. Requests that fail because the model is gone indicate the Retired state. Full support together with a recommendation for use is what Anthropic means by Active, the remaining one of its four lifecycle terms.